**Changing or clearing one Slack channel's Claude Tag settings**

To change a few of a channel's Claude Tag settings, a caller sends only those; everything left out stays untouched. To make the channel go back to inheriting a setting, the caller sends null for it. The request is all or nothing, since a single refused value means no setting gets stored. A 400 comes back if the target is a group direct message, which cannot hold settings. In the beta Claude Tag API this operation is Update Slack Channel:

```
POST /v1/organizations/claude_tag/slack_channels/{id}
```